Rosa is building an assistant for a property management firm and assumed she would need long if-then rules deciding when to look up a tenant record or file a repair ticket. With tools in the Model Context Protocol (MCP), she does not write that decision logic. A tool is a function that an MCP server exposes with a name, description and input schema. Tools are model-controlled: the model decides when to call one, based on the user's request. Her AI application then sends the call to the server with `tools/call`, and the server runs it.

Model control does not remove people from the loop. MCP emphasizes human oversight of tool use, so Rosa's application can ask staff for approval before an individual call, such as filing a ticket, is executed.